**Troubleshooting: the "How do you want to sign in?" dialog box doesn't appear**

*Symptom.* Your remote MCP connector has a Verified listing and offers Claude as a sign-in option (in beta). A person connects it in Claude but never sees the dialog box with **Continue with Claude**, and lands on your login page.

This is often expected behavior. Whenever Claude doesn't show the dialog box, people connect through your login page as usual. Check these causes first.

*The person is in a Claude mobile app.* The mobile apps don't show the dialog box on any plan. Claude shows it on claude.ai and in Claude Desktop. A phone is not the obstacle in itself, because claude.ai in a phone's browser does show it.

*A Team plan Owner added the connector for the organization.* That action produces no dialog box. On the Team plan, a member sees it when they first connect the connector, and sees it again if they retry a first sign-in that they left unfinished. To reproduce the dialog box on Team, watch a member's first connection and not the Owner's setup step.

*The person is on the Enterprise plan.* There, the dialog box appears only on your connector's test page, so adding the connector from anywhere else won't show it. If Enterprise organizations are part of your audience, support auto-connect as well.

These three causes are not the only cases with no dialog box, so keep your login page working as a complete route into the connector.